`make enforce-check` is the one step of the `openshell-policy` quickstart (anthropics/claude-quickstarts) that tests the host rather than the code. A policy proof compares two files, while actual enforcement depends on where the NVIDIA OpenShell sandbox runs. Using one throwaway sandbox, the check sends a read, a write, a request to another host and a request from another program, and looks for OpenShell's own decision on each. It can matter behind an egress proxy that intercepts TLS, where OpenShell sees no requests and method and path limits go unenforced.

```sh
make enforce-check    # one throwaway sandbox, four requests, four "ok" lines
```